**Q: Claude can currently write to acme/api through our Claude Tag Bundle. We want it read-only. One call or two?**

One call, carrying both lists. To move a repository between write and read-only access with the Claude API's beta Update Bundle Repositories endpoint, include `repositories` and `read_only_repositories` in the same request. Suppose the Bundle has write access to `acme/api` and `acme-labs/*`, and read-only access to `acme/docs`. You would send:

```json
{
  "repositories": ["acme-labs/*"],
  "read_only_repositories": ["acme/docs", "acme/api"]
}
```

Both arrays are full replacements, so keep the entries you aren't moving. Promoting a repository from read-only to write access works the same way, with both lists in one request.